Looking up policy documents, coordinating interviews and keeping track of candidate history are three tasks that map onto components in Anthropic's agent-sdk-workshop. Candidate history goes to `memory`, interview coordination goes to `schedule`, and policy docs go to `knowledge`. Put together, they form the HR / people-ops agent, one of the ideas listed for anyone unsure what to build in the workshop's blank-canvas Freeform breakout.